The `.` argument makes `ant apply` (`ant` CLI 1.30.0 or later) work on a whole project directory rather than one file. Agents, skills, environments, memory stores, and deployments in the project are all applied to the Claude API. When the run finishes, the lockfile `claude-lock.json` holds an entry for every file in the project.

```bash
ant apply .
```